**Q: I'm new to protocol writing. What goes in the first two numbered sections of a protocol made with the clinical-trial-protocol skill in anthropics/healthcare?**

The skill's fixed table of contents gives each of them three subsections. Section 1, Protocol Summary, holds 1.1 Synopsis, 1.2 Schema and 1.3 Schedule of Activities, abbreviated SoA.

Section 2, Introduction, starts with 2.1 Study Rationale and 2.2 Background, then moves to 2.3 Risk/Benefit Assessment. That last subsection is divided further into 2.3.1 Known Potential Risks, 2.3.2 Known Potential Benefits and 2.3.3 Assessment of Potential Risks and Benefits. Risks and benefits are therefore listed separately first and assessed together in the third part.